The wage-hour-qa skill in Anthropic's claude-for-legal employment-legal plugin defines the FLSA regular rate broadly. Citing 29 U.S.C. §207(e), it says the regular rate is not just the hourly wage but all remuneration for employment, except the eight statutory exclusions in §207(e)(1)–(8). Its examples of excluded pay are discretionary bonuses, gifts, premium pay, expense reimbursements, profit-sharing plans meeting the DOL regulations, stock options meeting §207(e)(8), and retirement/insurance contributions. Whatever falls outside those eight exclusions is counted in the rate.